**Taking inference credentials from an AWS named profile**

Claude Desktop on 3P (Claude Desktop configured for third-party inference) can draw its inference credentials from an AWS named profile. This option is unavailable on Amazon Bedrock Mantle, which authenticates with a bearer token and disregards the profile setting. Where the option does apply, the administrator enters the profile's name in **AWS profile name**. That setting is the string key `inferenceBedrockProfile`, supported from version 1.2581.0.